A knitting-pattern editor shows a gauge of how large each prompt to Claude is. After the developer began reusing the stitch library across calls, the gauge dropped to nearly empty even though the same text is still sent.

The gauge reads `input_tokens`, which is not the full prompt size once prompt caching is in use on the Claude API. That field covers only tokens after the last cache breakpoint and excludes tokens read from or written to the cache. The real total is the sum of three `usage` fields, as this Python SDK code computes:

```python
client = anthropic.Anthropic()

response = client.messages.create(
    model="claude-opus-5-6",
    max_tokens=1024,
    cache_control={"type": "ephemeral"},
    system=stitch_library,
    messages=[{"role": "user", "content": "Check row 12 of my cable pattern."}],
)
usage = response.usage
total_input_tokens = (
    usage.cache_read_input_tokens
    + usage.cache_creation_input_tokens
    + usage.input_tokens
)
```

Here `stitch_library` is the app's reference text, and `total_input_tokens` is the value that the gauge should display.